**We've got a pile of older decks already. Am I right that Beautiful.ai MCP can work on those too, not only on ones it generated?**

That's right. Beautiful.ai MCP, the Beautiful.ai connector listed in the Claude marketplace, can continue on a deck it just built or on any deck you already have. The edits it offers are the same in either case. At the slide level it can rewrite slides, add new ones or redesign them. At the deck level it can restructure the presentation. It can also add images, and the listing names three places those come from: stock photos, web search, or your Team Assets. All of this happens with you in the chat.